A consultancy's finance engineer keeps a spreadsheet that maps each coding conversation to a client billing code, and consultants keep forgetting to fill it in. She already exports sessions with the Compliance API.

Session tags can carry that label. In eligible Claude Enterprise organizations, users can set tags, such as a cost code, on a local Claude Code or Cowork session, meaning one that runs on the user's machine. The session must not be in a claude.ai project.

All three local session endpoints (list, retrieve, and messages) return a `tags` object, which has the same format as a chat's `tags` object:

```json
"tags": {
  "cost_code": "CC-4410"
}
```

Her export job, which authenticates with a Compliance Access Key holding the `read:compliance_user_data` scope, can read `tags.cost_code` from whichever of the three responses it already fetches.